**Q: I set `additionalProperties: false` at the root of my schema for Claude structured outputs. I figured nested objects could leave it off, or set it to `true` for flexibility. Is that OK?**

It isn't. With structured outputs in the Claude API, where Claude's output is held to your JSON schema, `additionalProperties: false` is required on every object, nested ones included. Any value other than `false` is unsupported, which rules out `true`.

```json
{
  "type": "object",
  "properties": {
    "address": {
      "type": "object",
      "properties": {"city": {"type": "string"}},
      "additionalProperties": false
    }
  },
  "additionalProperties": false
}
```

For open-ended keys, model the data as an array of `{key, value}` items instead.